**Changing the message "Continue from where you left off."**

`Continue from where you left off.` is what Claude Code sends to Claude by default when a deferred tool call is resumed with `-p`, and when `CLAUDE_CODE_RESUME_INTERRUPTED_TURN` carries an interrupted turn forward without resending the original prompt. To substitute your own wording, put it in the environment variable `CLAUDE_CODE_RESUME_PROMPT`. Assigning an empty string does not remove the message, because Claude Code then uses the standard text.

```bash
export CLAUDE_CODE_RESUME_PROMPT="Finish the remaining steps of the task."
```